Creating a batch of on-chain wallets in Tres Finance is done with a GraphQL mutation sent via the TRES MCP, and its response has two parts. `internalAccounts` lists each account's `id`, `name`, `identifier`, `parentPlatform` and `status`. `validationResults` pairs an `iaIdentifier` with a `validationResult` holding `issueType` and `errorMessage`. The wallets go in through the `internalAccounts` argument, typed `[InternalAccountInput]`. The mutation is `updateBatchInternalAccounts`, which Claude uses under the `tres-wallets-upload` skill in the TRES Finance plugin for Claude Code.